Grace, the only developer at a small translation bureau, wants to change one workspace's cap from her terminal without setting up a project. A single curl call to the Claude API's Set Workspace Rate Limits endpoint does it. With `WORKSPACE_ID`, `RATE_LIMIT_ID` and `ANTHROPIC_API_KEY` set in her shell, she can run:

```bash
curl https://api.anthropic.com/v1/organizations/workspaces/$WORKSPACE_ID/rate_limits/$RATE_LIMIT_ID \
    -H 'Content-Type: application/json' \
    -H 'anthropic-version: 2026-10-21' \
    -H "Authorization: Bearer $ANTHROPIC_API_KEY" \
    -d '{"limits": [{"type": "fast_itpmca", "value": 0}]}'
```

`RATE_LIMIT_ID` is the `id` of the organization's rate-limit entry to override. The key travels as a bearer token in the `Authorization` header. This body sets the workspace's override for the `fast_itpmca` limiter type to 0, and Grace swaps in the `type` and `value` she needs. Limiter types she leaves out keep their current value, and the change takes effect within about an hour.